The `cold-start-interview` skill in the privacy-legal plugin (Anthropic's claude-for-legal repository) tells Claude to turn the user's reference privacy impact assessment (PIA) into a template. Claude is to extract its section headings, its depth of analysis and the format of its risk statements. That extracted structure becomes the default output format for the pia-generation skill, which drafts new PIAs.